`evaluation.xml` supplies the tasks for the sample run in the Claude Cookbook "Tool evaluation" notebook (September 10, 2025). The run loads 8 numeric tasks from it: compound interest, projectile distance, sphere surface area, population standard deviation, pH, a mortgage payment, photon energy and a quadratic root. Most prompts state the answer format. Six ask for rounding to 2 decimal places, the photon task asks for scientific notation such as `3.61e-19`, and the quadratic task asks for the exact value.